# Four misreadings of Compliance API responses, corrected

Some signals from the Claude Platform Compliance API say less than they appear to. Below, "shared limit" means the 600 requests per minute that a parent organization gets across all its keys.

**"`retry-after: 1` from a remote session endpoint means the budget refills in one second."** Remote sessions run in the cloud, and their endpoints have a second request budget on top of the shared limit. A 429 from it always carries `1`, which is only the shortest allowed wait. Any `anthropic-ratelimit-*` headers on that response describe the shared limit instead, so a repeat calls for exponential backoff.

**"Deletes are throttled only by the shared limit."** In the new projects experience, `DELETE /v1/compliance/apps/projects/{project_id}` on a project and `DELETE /v1/compliance/apps/chats/files/{claude_file_id}` on one of its files also spend a delete budget held by the parent organization. Its 429 likewise carries `retry-after: 1` as a minimum, and repeated refusals need exponentially growing waits.

**"A 503 on one of those deletes means nothing was removed."** When that 503 has no error code, the delete might have run partly or completely. The client retries it the way it would after a timeout. A 503 coded `deletion_not_run` with `x-should-retry: false`, or coded `organization_data_location_unknown`, is a separate case and falls outside ordinary backoff retries.

**"The rate-limit headers always track the 600-request budget."** The Security posture endpoint has a lower limit of its own. Its `anthropic-ratelimit-requests-*` headers report the limit that refused the request; when neither refused it, they report the one with fewer requests left. A low `anthropic-ratelimit-requests-remaining` there may therefore belong to the endpoint rather than to the shared budget.